To get an access token for a Model Context Protocol (MCP) server with the company's identity provider (IdP) standing in the middle, an MCP client takes two steps. It first obtains a grant from the enterprise IdP, and then trades that grant at the Authorization Server of the MCP server. The grant is called an ID-JAG, short for Identity Assertion JWT Authorization Grant, and this delegated flow is defined by MCP's Enterprise-Managed Authorization extension.